**List RBAC Groups response fields**

The List RBAC Groups endpoint of the Claude API (`GET /v1/organizations/rbac_groups`, for Claude Enterprise organizations only) returns an object with three top-level fields:

- `data` is an array of `RBACGroup` objects.
- `has_more` is a boolean.
- `next_page` is a string or null.

The groups themselves are in `data`. The other two fields support pagination: `has_more` indicates whether more results exist in the requested page direction, and `next_page` is the token for retrieving the next page.